What location details does each file store need for the Files API on a self-hosted Claude Managed Agents server? A storage account plus a container in that account describe the `azure` store, through `files.store.azure.account` and `files.store.azure.container`. A bucket name describes the `gcs` store, through `files.store.gcs.bucket`. Those two stores work only with `store.backend: postgres`. The path of an existing directory describes the `directory` store, which is for servers on one host, through `files.store.directory.path`.